A developer tuning a real-estate listing writer on the Claude API opens `trajectory/scores.tsv`, which records how each eval case has scored across rounds. He sorts the whole file for cases that never improve and plans to aim the next prompt change at them. He has read no test transcripts, so he assumes his held-out set is still clean.

The file holds both train rows and test rows. In hill-climbing, train cases guide changes, while test cases are held out to measure whether those changes generalize. Feeding test-row score movement back into a change proposal leaks the held-out signal, even with the transcripts unopened.

When using `trajectory/scores.tsv` to pick focus cases, filter to train rows only, those whose case IDs appear in `_state.json.train_ids`. Give the same filtered rows to any analyzer subagent that proposes the change.